**Other tools in the JupiterOne connector for Claude**

The JupiterOne connector gives Claude users natural-language access to their JupiterOne security and IT asset graph. Most of its tools deal with queries, alerts, rules, dashboards and integrations. Its Claude marketplace listing also names three tools outside those groups: `list-accounts`, `test-connection` and `get-raw-data-download-url`.